A CMEK external key config in the Claude API, represented by the `ExternalKey` object, describes a KMS key and is scoped to the organization. Workspaces attach to a config. As soon as any workspace references it, the provider fields become effectively immutable, because the data already encrypted needs that config to be decrypted. Configs are created with `POST /v1/organizations/external_keys`.